**Sections of an impact report created by Claude**

An impact report from Claude begins with analysis of the uploaded data to find the strongest evidence of impact. The finished document contains these sections:

- **Executive Summary**: biggest achievements and key metrics
- **Program Overview**: what the organization does and whom it serves
- **Outcomes & Impact**: participant results in tables and charts
- **Participant Demographics**: who was served
- **Narrative Elements**: stories and quotes
- **Financial Overview**: revenue sources and use of funds
- **Forward-Looking Goals**: next year's objectives

The report tells the organization's story through both numbers and narrative.